The last four items on the policy-starter checklist (ai-governance-legal plugin, Anthropic's claude-for-legal repository) describe optional parts of an AI usage policy. Incidents and reporting, item 7, says what counts as an AI incident, how to report it and who handles it. Enforcement, item 8, says what happens on a violation and links to the disciplinary framework. Review cadence and ownership, item 9, covers how often the policy is updated, who owns updates and how changes are communicated. Glossary, item 10, defines terms such as GenAI, approved tool, high-risk use, consequential decision and confidential data.